# Worked Example: One Marketplace, Two Projects in Claude Code

Dana works on two repositories, `storefront` and `billing`. Her team publishes Claude Code plugins through a marketplace, a catalog of installable plugins, named `acme-tools`. One entry in its `marketplace.json` is called `release-notes`.

**Step 1: adding the marketplace.** Inside `storefront`, Dana runs `claude plugin marketplace add` for `acme-tools`. The command writes in two places. The marketplace goes into `extraKnownMarketplaces` in her user settings, and it goes to disk.

**Step 2: seeing what was recorded.** Under `~/.claude/plugins/`, the file `known_marketplaces.json` now has a record for `acme-tools`. That record carries its `source`, `installLocation`, `lastUpdated`, and `autoUpdate`.

**Step 3: installing and enabling.** Dana installs the plugin. Because it came from a marketplace she added, its id is the entry name followed by the marketplace name: `release-notes@acme-tools`. A settings file switches it on like this:

```json
{
  "enabledPlugins": {
    "release-notes@acme-tools": true
  }
}
```

Setting the value to `false` turns it off.

**Step 4: moving to the other project.** In `billing`, Dana does not add `acme-tools` again. Claude Code keeps one `known_marketplaces.json` per user rather than one per project, so the marketplace is already available there.

**Which key did what.** Two settings keys appeared in this example, and they answer separate questions. `extraKnownMarketplaces` declares the marketplaces that should exist, which here means `acme-tools`. `enabledPlugins` declares the plugins that should be on, which here means `release-notes@acme-tools`.